**Q: There was a CA on our Claude Enterprise MCP tunnel that nobody recognized. Our Owner revoked it, so is the matter closed?**

No. When no one can account for a certificate authority (CA) listed under **Certificates**, you also need to follow the response for a compromised tunnel. That holds even though the Owner has already revoked the CA.

One case counts as explained: a single entry for a CA that an install lost is accounted for. That stops applying if the lost CA's key could be exposed, in which case follow the compromise response too. For a research preview tunnel in claude.ai, these instructions apply only on release 3.0.0 or later.